One way to lose namespace protection silently in Anthropic Sandbox Runtime (srt) on Linux is to keep running an old seccomp helper. If the helper binary predates the release that introduced the limit on creating namespaces, it enforces no limit at all, and srt does not say so. This affects, for example, an embedder's own build passed in through `seccomp.applyPath` or `seccomp.argv0`. Restoring the limit means compiling the helper again from the current release's sources, which are in `vendor/seccomp-src`.